**Locating a bad character without seeing the credential**

To show where a header value is broken, Claude Code gives a position and counts and never prints the value. A phrase like `it contains a line break at character 41 (120 characters on 2 lines)` uses only fixed wording and character counts, with the first character numbered one. You find this description after the second `·` of an invalid header message, for instance one beginning `Invalid auth token · Fix external auth token`.